**Q: Shortcut for a fast web lookup in the Nimble plugin?**

Use the `/search` command. The Nimble plugin for Claude provides it for quick web lookups, and you write the query directly after the command. The plugin's listing gives this example:

```
/search latest Python release notes
```

The command is an additional option. You can also ask Claude in ordinary words to search the web with Nimble, for instance "search for recent funding rounds in AI startups", and `/search` is there when a quick lookup is all you need.